To switch a Claude deployment in Microsoft Foundry to the other hosting option (Hosted on Azure or Hosted on Anthropic) without touching the endpoint URL or the authentication setup, create the replacement deployment inside the Foundry resource already in use. Creating it elsewhere is also allowed, at the cost of extra edits: the application then needs the endpoint and credentials of the new Foundry resource.